The control plane / data plane split assigns each Claude API call a home. Control-plane work, meaning defining and configuring fairly static resources such as agents, goes to the Anthropic CLI (`ant`). Data-plane work, meaning dynamic resources such as sessions and events, goes to an Anthropic SDK. Neither tool unlocks something the other lacks, since they hit one and the same API. What differs is where the call lives.